Where do the monitoring settings for Claude calls go? A new engineer on a warehouse inventory assistant asks this after being told to adjust how the Python service records its requests, and he has been searching the arguments of each call.

In the Anthropic Python SDK, OpenTelemetry tracing is configured through one option of the `Anthropic(...)` client, named `open_telemetry`. It accepts two forms. A dict tunes tracing, with keys such as `tracer_provider` (the OpenTelemetry object that produces spans, the records of operations), `traces` (which holds `content_mode`) and `conversation_id`. The value `False` turns spans off for that client.

```python
from anthropic import Anthropic
from opentelemetry.sdk.trace import TracerProvider
from opentelemetry.sdk.trace.export import ConsoleSpanExporter, SimpleSpanProcessor

provider = TracerProvider()
provider.add_span_processor(SimpleSpanProcessor(ConsoleSpanExporter()))

client = Anthropic(
    open_telemetry={"tracer_provider": provider, "traces": {"content_mode": "content"}}
)
quiet_client = Anthropic(open_telemetry=False)
```

The first client uses `provider` and records content, while the second produces no spans.